**When a Claude for Government admin script stopped working after 2026.11.19.1**

An administrative script that broke while the Admin Console and the documented APIs carried on normally may have depended on a route that was never documented. The person to contact in that situation is the agency's Anthropic representative. A possible cause is a breaking change in Claude for Government release 2026.11.19.1, which took away a few undocumented admin routes and left documented behavior unchanged.